The evaluator-optimizer workflow, a loop between a generating agent and an evaluating agent, is a poor fit in several cases listed in Anthropic's "Common workflow patterns for AI agents—and when to use them" (March 5, 2026). Anthropic says to skip it when first-attempt quality already meets needs, for real-time applications requiring immediate responses, for simple routine tasks like basic classification, when evaluation criteria are too subjective for an AI evaluator to apply consistently, and when resource constraints outweigh quality improvements. Where deterministic tools exist, such as linters for code style, Anthropic says to use those instead.